400 Bad Request, rather than 404, is the status that the Claude Compliance API session endpoints use when the session ID in the path is malformed. Each kind of session has its own required form. Local sessions, which run on users' machines, need a well-formed `clls_` identifier. Remote sessions, which run in the cloud, need a well-formed `cse_` identifier. A 400 should not be resent unchanged; correct the ID first.